**Q: I assume Anthropic's pitch to state and local governments is that their agencies have too few people who really know the old systems they run. Have I got that right?**

Yes. On the page for its webinar "Claude Code for State and Local Governments," Anthropic argues that state and local agencies have no shortage of engineering work. What they lack, in its view, is engineers who understand the systems the agencies inherited. Anthropic gives three examples of such inherited systems. Benefits eligibility runs on COBOL, permitting runs on aging .NET, and there are tax and DMV systems whose original authors have retired, as the page puts it, "two budget cycles ago."